Code that reads an API key's creation or expiry time from Anthropic's Admin API should be ready to parse a string such as `2024-10-30T23:58:27.427722Z`, which has six digits after the seconds and ends in `Z`. The example response uses this form for both values. They are found in the `created_at` and `expires_at` fields of the `APIKey` object returned by Retrieve API Key, `GET /v1/organizations/api_keys/{api_key_id}`, which is called with an Admin API key.